**Q: I'm fairly new to this. When a Claude turn ends early, do I have to write my own logic to get it going again, or does the TypeScript SDK have something ready-made?**

There is a ready-made piece. The Anthropic TypeScript SDK added a middleware named `betaAutoResumeMiddleware` in version 1.25.0, released on 2026-12-22, and its job is to resume a turn that stops early.

If you work with the SDK's threads, that version also gave them the ability to resume a turn from its token. Both features shipped in the release that added API support for resumption, where you send the `resumption-2026-10-08` beta and enable `resumption` to continue a response that stopped at a limit.